Teams whose files are handled by both people and AI can find a listing aimed at that situation in the Claude marketplace on claude.com. The product there presents itself as an audit trail and governance layer, and its own wording says the layer covers "every file your team and your AI touch." That self-description belongs to Rockhopper, whose marketplace page sits at claude.com/marketplace/plugins/rockhopper.